`NewToolRunner` in the Go SDK's `client.Beta.Sessions.Events` namespace returns the session tool runner for Claude Managed Agents, a helper with three jobs: it runs custom tool calls that are allowed, sends their results to the session, and reconnects. Two jobs fall outside it. The runner sends no tool confirmations, and it does not show the agent's messages. For that reason it runs beside an event loop that the application writes. Use the latest SDK, since an older runner can run a denied call.